**Creating and changing Drive files: metadata versus content**

File content goes through the `/upload` host in the Google Drive API v3, both when a file is first created and when it is updated. Metadata is handled on the ordinary paths. A new metadata-only file is described by a File resource body containing `name`, `mimeType`, `parents[]`, `description`, `properties{}` and `appProperties{}`. Later metadata changes can use the parameters `addParents`, `removeParents` and `supportsAllDrives`. The google-drive-api skill in claude-tag-plugins gives the create and update calls, in that order, as:

```
POST /files
PATCH /files/{fileId}
```